**Does Anthropic hand me the client assertion?**

*I registered my app for Sign in with Claude and can't find a token to download. Also, is `aud` just my client ID?*

The assertion comes from your side: your own identity provider issues it. It's a short-lived JSON Web Token (JWT) that your app uses to authenticate to `auth.claude.com`, and where you obtain it depends on your platform.

Don't guess at the audience. Open your app's **Client authentication** tab and find **Expected audience**. The JWT's `aud` claim must be that value. Public clients have no assertion at all, and apps with a client secret send `client_secret` instead. Sign in with Claude is in beta, so its parameters and behavior can change.